**Is it fine to let Claude run scripts in a logged-in browser session?**

*My agent signs in to our dashboard, and running a bit of JavaScript would make scraping the tables much quicker. I assumed those scripts were restricted somehow.*

They run with the page's full privileges, so don't enable them there. The member tool in question is `javascript_exec`, part of the Claude API's browser toolset (`browser_toolset_20260801`), and it should be used only in browser sessions that hold no credentials. A signed-in dashboard session doesn't meet that condition. The member is off by default, so leaving it out of `configs` keeps it disabled. In a session without credentials, you can enable it if your application's executor implements it and the task calls for it.